**Troubleshooting: 400 and 409 errors on Claude Managed Agents memory store requests**

A memory store is the Managed Agents container for text documents, called memories, that persist across sessions. Three failures on its endpoints have specific causes.

**A 400 when two beta headers are sent.** Memory store endpoints have their own beta header, `anthropic-beta: agent-memory-2026-07-22`. It replaces `managed-agents-2026-04-01`, the header used for agents, environments, sessions, vaults, deployments and deployment runs. A memory store request carrying both is rejected with a 400. Remove the `managed-agents-2026-04-01` value from these requests. Calls made through the Python or TypeScript SDK under `client.beta.memory_stores.*` get the correct header automatically, so look for code that adds the other one by hand.

**A 409 with `memory_path_conflict_error`.** This comes from CreateMemory, `POST /v1/memory_stores/{memory_store_id}/memories` (SDK method `memories.create`). A memory already sits at the `path` you asked for. The error includes `conflicting_memory_id`, which identifies the occupant. If you meant to change that document, pass the ID to UpdateMemory, `POST /v1/memory_stores/{memory_store_id}/memories/{memory_id}`, which can change `content`, `path` or both. Otherwise, choose a different path.

**A 409 with `memory_precondition_failed_error`.** This comes from UpdateMemory when the request included a `precondition` of the form `{"type": "content_sha256", "content_sha256": ...}` and the hash did not match. The stored content differs from the content you hashed. Read the memory again and rebuild the change on the current text.

Both conflicts share status 409, so branch on the error type and not on the status code alone.